**Where do I see the expiry date of the environment key? Self-hosted Managed Agents, installed with Helm.**

Describe the Secret named `cma-environment` in the `cma` namespace, which is where the dispatcher and sandbox pods run:

```bash
kubectl -n cma describe secret cma-environment
```

This tells you when the environment key that the self-hosted Claude Managed Agents Helm charts created will expire. That key lasts 365 days, and the server chart's `helm upgrade` replaces it only when it expires within 60 days, so the date tells you whether a renewal would take effect yet. The command concerns the chart-created key. A key that you minted yourself for your own workers is managed with the `cma-server-admin` CLI.